Directions that Claude should receive in each session able to use a given Claude Tag Bundle can be stored on the Bundle itself, alongside the named set of access that it represents in Slack. The text is added to each such session's instructions and is limited to 10,000 bytes of UTF-8. A null or empty value means that the Bundle carries none. In the beta Create Bundle request of the Claude Tag API, this text goes in the optional `instructions` parameter.